`GET /v1/sessions/{session_id}/threads/{thread_id}/stream` is StreamThreadEvents in Claude Managed Agents (beta). It streams one thread, the event stream of a subagent in a multiagent session, over SSE (server-sent events). The URL goes straight from the thread ID to `stream`, with no `events` segment, although the SDK names include one:

```
Python, TypeScript: client.beta.sessions.threads.events.stream
Go:                 client.Beta.Sessions.Threads.Events.StreamEvents
```